**Long stretches without an idle event**

A developer watching a Claude Managed Agents (beta) session sees no idle events for as long as a dynamic workflow run is running. This is expected, because a running run keeps the session's status at `running`. The quiet breaks only when every thread has stopped working and one of them needs something from the client. At that point the session emits `session.status_idle` with `requires_action`.